Quick, Standard and Deep are the three review levels in Claude Code Review, and Standard is the default when an organization sets none. A repository lacking its own level takes the organization's. The Claude Compliance API writes these levels as "low", "medium" and "high" respectively, so a Deep setting shows up as "high". The organization's level is found in `review_level` on the `claude_code_review_config_updated` activity, which omits the field when no level has been chosen.